**Egress choices on EKS and other clusters**

Running Claude Managed Agents (beta) sandboxes on Amazon EKS, on another non-GKE cluster, or on GKE without Dataplane V2 leaves a single egress mode in the `cma-sandboxes` Helm chart. In it, sandboxes can reach the public IPv4 internet, while private ranges, the cloud metadata server, and `egress.clusterCIDRs` addresses are blocked. The chart offers no host allow list on those clusters. Only GKE with Dataplane V2 gets the second mode, which is turned on by setting `egress.mode` to `fqdnGke`.